`subscriptions/listen` is the stream through which a Model Context Protocol (MCP) client receives change notifications in protocol version `2026-07-28`. The client opens it as a long-lived stream and names the notification types that it wants to receive. The server then delivers the notifications that match those types on the same stream. Change notifications are opt-in, so opening this stream is the step that turns them on. The messages themselves are JSON-RPC 2.0 notifications and need no response from the client.